An overnight job that grades hundreds of practice essays dies at the first bad request, and the teacher who wrote it wakes up to a half-empty spreadsheet. She wants the job to note what went wrong and carry on.

In the Anthropic Python SDK, `client.messages.create(...)` raises an exception when Claude Sonnet 5.5 rejects a thinking configuration or when the prompt is too long for the context window. Wrapping the call in `try` / `except Exception as e` catches it:

```python
import anthropic

client = anthropic.Anthropic()
try:
    client.messages.create(
        model="claude-sonnet-5-5",
        max_tokens=4000,
        thinking={"type": "enabled", "budget_tokens": 1024},
        messages=[{"role": "user", "content": "Grade this essay."}],
    )
except Exception as e:
    print(f"Request failed: {e}")
```

This call fails because it uses the legacy token-budget form of extended thinking; the model accepts only `{"type": "adaptive"}`. The printed exception shows the error code 400, an error object with a `type` (`invalid_request_error`) and a `message` explaining the cause, and a `request_id`.